A media producer keeps a mix of material in Microsoft 365: slide decks, PDFs, MP4 clips, and several other formats. Her studio has chosen labels that Claude should respect, and she wants to know which of her files are actually inspected for them.

For sensitivity label blocking, Claude's Microsoft 365 connector checks only five kinds of file: Word, Excel, PowerPoint, PDF, and MP4. Her decks, PDFs, and clips are within that set, while files in any other format aren't checked by the connector. The feature, announced on November 18, 2026 as a public beta rolling out on Claude Enterprise plans, lets an organization pick Microsoft Purview sensitivity labels so that Claude won't read the content of files and email carrying them. It works on a best-effort basis, so an unlabeled or mislabeled file of a checked type may still not be blocked.